Five tools work on Claude in Microsoft Foundry hosted on Azure: structured outputs, web fetch, web search, the MCP connector and tool search. Anyone who wants to learn how they operate there, and how to check that a setup has been done correctly, can find both topics among the stated learning goals of the webinar "Claude in Microsoft Foundry: Tool Integrations in Practice."